"Automatically import earlier third-party sessions" is the Enterprise Admin Console setting, under Capabilities > Claude.ai data import, that brings local data from an earlier third-party configuration into Claude Desktop on 3P, the desktop app running on a third-party inference provider. It's on by default in organizations that use the console. Outside the console, the automatic import runs only if an organization ID is configured and an admin sets `automatic3pImport`.